A civil engineer named Hiro wants to bundle large tables of material properties, two calculation programs and a thick explanatory guide with his skill. He hesitates, thinking all of it will be loaded whenever the skill is used, even for a quick question. With Agent Skills it isn't. Skills load through progressive disclosure, in levels, and resources form the third level. Files such as those in `scripts/`, `references/` or `assets/` are loaded only when required, unlike the `name` and `description`, which load at startup, or the `SKILL.md` body, which loads on activation. Hiro can put the programs in `scripts/`, the guide in `references/` and the tables in `assets/`. A task that never needs the tables leaves them unloaded.